**Matching a completion message to its elicitation in MCP**

If an MCP client receives a completion message whose ID it does not recognize, or one it has already seen completed, it MUST ignore the message. Servers have matching duties: address only the client that initiated the elicitation, and repeat the `elicitationId` that the original `elicitation/create` request established.

```json
{"jsonrpc": "2.0", "method": "notifications/elicitation/complete", "params": {"elicitationId": "550e8400-e29b-41d4-a716-446655440000"}}
```

These requirements apply to `notifications/elicitation/complete` for URL mode elicitation under Model Context Protocol proposal SEP-1036, created 2025-07-22, which does not reflect later protocol changes.